When an AI product produces something harmful, incorrect or infringing, the customer needs to know whether the vendor accepts any liability, how that liability is capped and what is carved out. Related questions are who owns generated content, whether the vendor gets a license-back on outputs, whether an IP indemnity is offered, whether the vendor must give notice of material model changes, and whether version pinning is available. These are the liability, output ownership/IP and model changes checks of vendor-ai-review, a skill in Anthropic's claude-for-legal repository.